Seven requirements decide whether a Claude Code plugin component is up to standard. It needs to match plugin-dev's patterns, carry correctly formed names, come with working examples, have proper documentation, pass through validation with utilities, and be tested in Claude Code. The remaining requirement, strong trigger conditions, concerns skills and agents. The list makes up the quality standards of `/plugin-dev:create-plugin`, the guided command in Anthropic's plugin-dev plugin.